# Reference card: multiagent orchestration at a glance (Claude Managed Agents)

**Purpose.** One agent coordinates with others in a single session to finish complex work. Because the agents can run in parallel with isolated contexts, output quality benefits, and the work can also complete sooner.

**Terms.**

- *Subagents:* the session's agent delegates tasks itself and reads what each subagent reports.
- *Dynamic workflow:* a program the agent writes that runs many agents in the background and combines their results.
- *Advisor:* a model the agent consults for guidance while it does the work itself.

**Status.** Beta, as part of Managed Agents. The beta header is `managed-agents-2026-04-01`.

**Platforms.** Beta on the Claude API, Amazon Bedrock, Claude Platform on AWS, and Claude Models on Google Cloud (Anthropic managed). On Amazon Bedrock, the `multiagent` block takes only the `coordinator` type, without `multiagent_20261001` or advisor models.

**Data retention.** The feature is not eligible for zero data retention (ZDR). The one exception is self-hosted Managed Agents under Legacy ZDR. Sessions are stateful resources, and a transcript stays until you delete it.

**Supported models, by family.**

| Family | Model IDs |
| --- | --- |
| Fable | `claude-fable-5-2`, `claude-fable-5-1`, `claude-fable-5` |
| Mythos | `claude-mythos-5-2`, `claude-mythos-5-1`, `claude-mythos-5`, `claude-mythos-preview` |
| Opus | `claude-opus-5-6`, `claude-opus-5-5`, `claude-opus-5`, `claude-opus-4-8`, `claude-opus-4-7`, `claude-opus-4-6`, `claude-opus-4-5-20251101` |
| Sonnet | `claude-sonnet-5-6`, `claude-sonnet-5-5`, `claude-sonnet-5`, `claude-sonnet-4-6` |
| Haiku | `claude-haiku-5-5`, `claude-haiku-4-5-20251001` |